# Design Note: Workload Identity Federation Layout for EKS Environments

**Context.** Our inference service calls the Claude API from Amazon EKS in production, staging, and development. It authenticates with Workload Identity Federation (WIF), where a federation issuer describes who signs the identity token and a federation rule maps matching tokens to an Anthropic service account.

**Provisioning.** The resources can be created in two ways with the same values. One is the Claude Console wizard: on the Workload identity page (`platform.claude.com/keys/workload-identity`), click **Connect workload** and pick the **AWS** tile, and it sets up the issuer, a service account, and a rule. The other is the Admin API.

**Issuers.** Since an EKS issuer exposes its JWKS endpoint publicly, each issuer uses discovery mode. Production's is:

```json
{
  "name": "prod-eks-uswest2",
  "issuer_url": "https://oidc.eks.us-west-2.amazonaws.com/id/6FA42E7BFDE8549CB...",
  "jwks": { "type": "discovery" }
}
```

**Rules.** Every environment gets a distinct rule with the tightest `match` block that works. We do not widen one prefix across environments. The production rule checks the Kubernetes `sub` claim together with the Anthropic audience:

```json
{
  "name": "prod-inference",
  "issuer_id": "fdis_...",
  "match": {
    "subject_prefix": "system:serviceaccount:inference:inference-worker",
    "audience": "https://api.anthropic.com"
  },
  "target": { "type": "service_account", "service_account_id": "svac_..." },
  "workspace_id": "wrkspc_...",
  "oauth_scope": "workspace:developer",
  "token_lifetime_seconds": 3600
}
```

**Rejected alternative.** We considered `system:serviceaccount:inference:*`. The final `*` makes it match by prefix, which suits only a namespace whose service accounts should all map to one Anthropic service account. Ours should not, so the rule pins the exact namespace and name.